**I render every `text` block from the Claude API, so I should see all of Claude Fable 5.2's between-tool commentary. Why is there none?**

That commentary comes back in a different block type. On Claude Fable 5.2, the updates written between tool calls, which report what the model found and what it will do next, are returned as progress-update `thinking` blocks.

There is a second catch. The `thinking.display` setting defaults to `"omitted"`, and at that value the text of those blocks is empty. A client that shows only `text` blocks can therefore appear silent through a long agentic turn. To surface the updates, change `display` to `"updates"` (beta) or `"summarized"` and render the `thinking` blocks that contain text.